Workload authorization grants in self-hosted Claude Managed Agents have rollback rules of their own. Read those rules before you continue with a rollback, which is the return to the release that ran before an upgrade. A rollback can lose the grants' credentials, and it can also bring back access that you removed.